Paying up to 2x the normal input price once per token buys cheap rereads on every turn afterwards. The premium covers writing tokens into a server-side store of model state, and later reads cost only a fraction of the input price since loading state is cheaper than computing it. Reuse works when a new request begins with exactly the tokens of a request just seen, leaving only the remainder to process. Lydia Hallie's article on Claude Code sessions (August 14, 2026) explains this mechanism, known as prompt caching.